The error `400 no non-archived thread is waiting on tool_use_id` can appear in Claude Managed Agents when multiple tools await approval together and their confirmations go out in separate, racing requests. Recovery means fetching the most recent `requires_action` again and responding to just the ids it still contains. Prevention means batching: the assistant-ui quickstart's controller collects clicks with a debounce so that simultaneous confirmations travel together in a single `events.send`.